**The follow-up request: four ingredients after a client tool call**

The follow-up request is the Claude API call your code makes after running the client tools Claude asked for. It consists of:

1. the earlier messages, kept as they were;
2. an `assistant` message whose content is the previous response's `content`, unchanged;
3. a `user` message with one `tool_result` block per `tool_use` block, including tools that failed;
4. the same `tools` that the first request carried.

Claude then uses those results to continue its response.